A developer at a municipal archive wants to join FFmpeg 7.0.2 with a web component into one program and share the result. The component is under version 3 of the GNU Affero General Public License, and she is unsure whether the two can be mixed.

They can. FFmpeg 7.0.2 falls under the GNU General Public License v3.0, which the anthropics/skills repository reproduces in THIRD_PARTY_NOTICES.md. Section 13, notwithstanding any other provision of the License, gives permission to link or combine any covered work with a work licensed under version 3 of the Affero license into a single combined work, and to convey the resulting work.

Two sets of terms then operate. The GPL continues to apply to the part that is the covered work. The special requirements of the Affero license's own section 13, concerning interaction through a network, apply to the combination as such.